A brand budget owner gets campaign reports after the money is spent. She wants numbers that help her choose where next month's spending goes, and she asks whether a home-built dashboard can really do that.

Matt Brown, Senior Manager of Influencer Marketing at Zapier, said his did. In Anthropic's Zapier Q&A he described the influencer marketing dashboard he built with Claude Cowork, which shows reach, views, clicks and conversions against quarterly goals. "What started as a reporting gap is now the system guiding our investment decisions across the entire influencer program," he said. According to Brown, the dashboard moves his team from retrospective reporting to forward-looking guidance. It informs three kinds of decision: which channels to double down on, which content performs best, and where to reallocate budget.